**`listen.trusted_proxies` log hints in the Claude apps gateway**

`listen.trusted_proxies` is a list of proxies in the Claude apps gateway, and the gateway writes log hints about it. Claude Code 2.1.318 (November 4, 2026) improved the wording of those hints. They were updated to say that the list should contain only a proxy that itself adds the connecting address to `X-Forwarded-For`.